**Finding which connected tools and memory files take up room**

Rafael leads a team whose agent connects to several MCP (Model Context Protocol) servers and loads memory files. To find what uses the most space, he has been disconnecting servers one at a time and comparing totals.

The TypeScript Agent SDK itemizes this in `SDKContextUsage`, the structured `/context` report (exported from v0.3.232). Each `mcp_tools` entry gives a tool's wire `name`, such as `mcp__linear__create_issue`, its `server_name` and its `tokens`. Each `memory_files` entry gives a loaded file's `path`, its `tokens`, and a source label such as `Project` or `User` in `type`.

```typescript
import type { SDKContextUsage } from "@anthropic-ai/claude-agent-sdk";

function itemize(usage: SDKContextUsage) {
  for (const t of usage.mcp_tools) console.log(t.server_name, t.name, t.tokens);
  for (const f of usage.memory_files) console.log(f.type, f.path, f.tokens);
}
```

Summing `tokens` by `server_name` gives Rafael a total for each server.